Picture a latency-sensitive app built on the Claude API whose tool accepts a block of code as one parameter. If the priority is seeing the start of that code early, and the client is able to handle JSON that arrives incomplete or invalid, the better option is fine-grained tool streaming. Standard buffered streaming buffers and validates each value first, which delays the opening fragment. The fine-grained mode drops both the buffering and the JSON validation.